**`MessageStream`, the tool runner and middleware: handling unknown data**

In the Anthropic Ruby SDK, `MessageStream`, the tool runner and middleware are the places where raising is most harmful, since an exception there tears down the caller's response. The repository's CLAUDE.md asks that hand-written code degrade the way the generated converters do: handle what it recognizes and pass the rest through. Fallback arms, the branches that catch anything unrecognized, should be no-ops unless the stream is genuinely malformed.